Claude Managed Agents works in terms of events instead of request/response. A session, meaning one run of an agent, is an ongoing stream in which every model call, tool call, and result is appended to a log that lives outside the process running the agent. Developers get real-time updates as events stream in, and they can resume any session later with no database or save-points to manage. History is preserved between interactions unless the session is deleted. When a session goes idle, its container is checkpointed so that work can pick up cleanly from where it paused.